**Who said what: attribution notes for the DoorDash Office Hours episode**

"Building the case for leaders who ship with DoorDash" belongs to "Office Hours with Boris Cherny," an Anthropic series. In each installment the creator of Claude Code interviews technical leaders on how their teams are changing, including their use of Claude Code, their organization design and their workflows. The guest here was Andy Fang, co-founder and CTO of DoorDash. These notes sort three points by speaker.

**On parallel sessions: Fang.** Cherny asked whether he runs one session or many. Fang replied that he has multiple repositories set up and tries to keep a couple of Claude Code sessions active at once. For a repository that needs multiple sessions, he turns to a git worktree so that he can work in the repo without conflicts.

**On trying a failed idea again: Cherny.** The observation came from the host. Before LLMs (large language models), he said, repeating the same idea over and over was dysfunctional. Now a product that did not work with an old model may simply work on a retry a couple of months later with a newer one. His wording was "Sometimes it just works," which stops short of a guarantee.

**On security: Fang.** He said that a lot more security-related issues were appearing, and he stressed that the trend was industry-wide rather than particular to DoorDash. His conclusion was that teams must work out how to get AI to help catch those issues ahead of a production release. As capabilities and throughput climb, he said, keeping up resembles a "cat and mouse game."